A marketing manager at a toy retailer can now produce dozens of campaign drafts with AI in an afternoon and asks whether they can go live unread. Anthropic's Enterprise AI Transformation Guide for Retail recommends human review of AI-generated marketing content before publication. It ties this to FTC requirements, under which, the guide says, AI-generated marketing claims must be accurate, endorsements must be disclosed, and sponsored content must be transparent. Its second recommendation is to develop clear brand guidelines for AI in order to prevent inaccurate product claims or synthetic reviews. In practice, the manager would put a person's review step ahead of publishing and write those guidelines for the AI.